Dana, an account manager, installed a Claude plugin that was supposed to reach her company's hosted customer tool. She asked Claude about a client in a claude.ai chat and got nothing from the tool.

The plugin bundles a remote MCP server, a connection of type `http` or `sse` with a fixed URL. Installing the plugin isn't enough in chat. The server is listed under **Connectors** on the plugin's page, and it works only once Dana adds or connects it there.

The other surfaces handle the same server a little differently. Cowork, which runs tasks in the Claude desktop app, loads the server, and she connects it under **Connectors** on the plugin's page as well. Claude Code loads the remote MCP server too.